**Q: Nobody on site knows our burden rate offhand. Does that stop the Claude for Manufacturing setup? And why does it want my name?**

Setup continues. Under the `onboarding` skill, a rate nobody knows becomes a marked placeholder with its assumption stated. It goes into the rates file alongside the confirmed rates, labelled, and onto the gaps list, which records what is still missing. When the real value arrives, the rate becomes confirmed and drops off the gaps list.

As for the name, each confirmed commercial rate carries the date and the name of the person who gave it. Claude is told to ask who is giving the rates, unless that was already said, and never to infer a name.